**Engineer here. How did RAINN technically connect Signal to its hotline systems?**

The starting point was a tool from Signal itself. As RAINN CTO William Bondurant explained to Anthropic, Signal provides a command-line interface (CLI) that developers can use to build connectors into support platforms. RAINN, the Rape, Abuse & Incest National Network, took that CLI and wired it into AWS, where the organization runs. The team then piped the conversations into RAINN's victim services console and implemented redaction logic, because in RAINN's case everything has to be anonymous and confidential. Its engineers did this work with Claude Code.